Diego, a sales development rep at a staffing firm, has an outreach campaign already set up in Apollo.io and needs to fill it with new people. Last quarter he added some contacts twice, so this time he wants repeats avoided and a look at the list before anyone is enrolled.

The `/apollo:sequence-load` skill in the Apollo plugin for Claude Code and Cowork handles that flow. It finds contacts matching his targeting criteria, enriches them, creates them as contacts with deduplication, and bulk-adds them to an existing Apollo sequence, which is Apollo's term for an outreach sequence. The skill previews candidates before enrollment, so Diego sees who is about to be added, and it shows a full summary afterward. Its bulk enrichment consumes 1 Apollo credit per person in the batch.